Prompts and responses from a customer's Claude traffic are copied, encrypted and placed in a bucket when the company serving that customer has set up Enterprise Frontier Safeguards (EFS) for them, an arrangement that is in beta. Related metadata goes to the same bucket. Either the serving company or the customer is the one holding it. EFS calls these encrypted copies Sealed Safety Data.